**Which ID goes first when changing a vault credential in Java?**

Adding a credential to a Claude Managed Agents vault (the beta container for MCP server credentials) puts the vault ID first. Rotating one, for example once a token has been refreshed, uses a different order in the Anthropic Java SDK: the credential ID leads, and the vault ID moves into the builder as `.vaultId(...)`. The method with that signature is `client.beta().vaults().credentials().update`. In the code, `rotatedAuth` is a built `BetaManagedAgentsMcpOAuthUpdateParams`.

```java
var params = CredentialUpdateParams.builder()
    .vaultId(vault.id())
    .auth(rotatedAuth)
    .build();
client.beta().vaults().credentials().update(credential.id(), params);
```